Amara's review agent is supposed to pick up where its last run ended, but she cannot tell from its report whether it remembered anything or quietly began again. Her current check is to open two reports side by side and compare them by eye.

The Claude Cookbook scheduled repository reviewer, a Python recipe for the Claude Agent SDK, turns that check into data. Its follow-up review must return two fields, `previous_review_id` and `previous_finding_ids`, which together carry the continuity assertion. If the reviewer carried the earlier review forward through its resumed session, the fields come back holding the first run's review id and finding ids, and Amara's code can assert on them. If the reviewer started over, the fields say so, and she learns of it from that run's log line.